AI Fluency for Scientists (beta) is a course on Claude Academy. It is a structured program that teaches learners how to approach their scientific work in an AI-fluent way. The course is made up of 40 lessons and takes about 3 hours from start to finish. It is currently labeled beta, and finishing it does not earn a completion badge.